`bashEditDiffEnabled` is the Claude Code setting tied to a Bash tool feature released in version 2.1.269 on September 11, 2026. That version added a diff to the Bash tool result, showing the changes to the files that a Bash command modified. The feature came with a condition: the diff applied when the Bash tool handles file edits.